**Setting up several legal practice areas from the command line**

Suppose a team covers commercial, privacy and corporate work in Claude Code. It registers a marketplace by giving either a GitHub URL or an absolute path, installs one plugin per practice, restarts Claude Code, and then runs each plugin's cold-start interview as setup:

```bash
/plugin marketplace add <path-to-this-repo>
/plugin install commercial-legal@claude-for-legal
/plugin install privacy-legal@claude-for-legal
/plugin install corporate-legal@claude-for-legal
# after restarting Claude Code
/commercial-legal:cold-start-interview
/privacy-legal:cold-start-interview
/corporate-legal:cold-start-interview
```

To keep those plugins current, the team runs `/plugin update`. The marketplace in question is Claude for Legal, from the GitHub repository `anthropics/claude-for-legal`.